Tom runs the internal tools catalog at a logistics firm and tags each Claude Code plugin with a catalog ID. He added the ID as a key of his own at the top level of each manifest, `.claude-plugin/plugin.json`. Claude Code strips unrecognized top-level keys, and `claude plugin validate` reports each one as a warning.

The `metadata` field is the place for that ID. It is a free-form object for the author's own data, and Claude Code doesn't read it.

```json
{
  "name": "route-planner",
  "metadata": { "catalogId": "cat-123" }
}
```

Since he edits many manifests by hand, Tom also wants his editor to suggest keys. The `$schema` field holds a JSON Schema URL for editor autocomplete. Claude Code ignores `$schema` at load time, so it serves only the editor.